**Meeting minutes: reducing the cost of a model-graded Claude eval**

*A fictional team meeting about the eval for a Claude-based support assistant. The eval is model-graded: a judge model scores each output.*

**1. Token counts corrected.** The first estimate counted only the app's input and output. For a model-graded eval, tokens per case also include the judge's input and output. Ines recomputed the figure from the rows of the pilot (the eval's first run) and reported it as `min / median / max` per case, replacing the single mean that had been circulated. The projected cost now exceeds the budget.

**2. Options reviewed.** Three levers are available when an eval costs too much.

| Lever | What changes |
|---|---|
| Cheaper judge | The grading model is swapped for a less expensive one |
| More aggressive caching | More of the run's input is cached |
| Trimming | Only the cases that discriminate between variants are kept |

**3. Discussion of trimming.** Marc proposed keeping the cases that the assistant fails every time, on the grounds that they are the hardest. Ines objected. A case that always fails reveals nothing from one improvement round to the next, and the same holds for a case that always passes. The group agreed to rank the pilot's cases by signal instead: score variance across reps (repeated runs of one case), distance from the median, and judge disagreement. The top K cases stay.

**4. Actions.**
- Ines prices the cheaper-judge option using the pilot's judge token counts.
- Marc produces the ranked case list and proposes a value for K.
- Olu looks for opportunities to cache more.